Retiring a deprecated v1 endpoint across API, web and mobile repos can be set as a goal: Claude makes one thread (a working session) for each repo to migrate callers, run tests and open PRs, and afterwards reports which of them have to merge first. Lowering an app's checkout p75 latency can also be a goal, with Claude asked to profile every endpoint, try out optimizations and open PRs in parallel threads. Both scenarios are Anthropic's own examples of using a redesigned project in Claude Code.